**The `connect()` method of `ResilientRTMSConnection`**

`connect()` opens both WebSockets for the RTMS (Real-Time Media Streams) bot in the Zoom plugin's example, part of Anthropic's knowledge-work-plugins repository. It calls `connectSignalingWithRetry` with the signaling URL and session key first, then `connectMediaWithRetry` with the media URL and the signaling socket, and finally `setupReconnectionHandlers()`. A failed connection is logged and the error is rethrown to the caller.

```javascript
async connect() {
    try {
        this.signalingWs = await connectSignalingWithRetry(
            this.rtmsInfo.signalingUrl,
            this.rtmsInfo.sessionKey
        );

        this.mediaWs = await connectMediaWithRetry(
            this.rtmsInfo.mediaUrl,
            this.signalingWs
        );

        this.setupReconnectionHandlers();

    } catch (error) {
        console.error('[RTMS] Initial connection failed:', error);
        throw error;
    }
}
```